**`unsetOptionCount` and `isPromptCovered` in Claude Code 2.1.323**

`unsetOptionCount` is a value that Claude Code 2.1.323 added to the result of `claude plugin install --json`. It gives the number of `userConfig` options that are not yet set. `isPromptCovered`, added in the same version, is one of the props that a mod's pane is drawn with. It tells the pane when a dialog, or a field above the prompt, covers the prompt.